**Is there known wording for a prompt that has Claude pick the best documents from a set of search results? I'd like to start from a template.**

The Claude Academy course on Claude with Google Cloud's Vertex AI uses this opening for its re-ranking prompt:

```
You are about to be given a set of documents, along with an id of each.
Your task is to select the {k} most relevant documents to answer the user's question.
Here is the user's question:
<question>
{query_text}
</question>
Here are the documents to select from:
<documents>
{joined_docs}
</documents>
```

Three placeholders need filling. `{k}` is the number of documents to select, `{query_text}` is the user's question inside `<question>` tags, and `{joined_docs}` is the candidate documents with their ids inside `<documents>` tags. The template then closes by asking for a JSON response containing a `document_ids` list.